**Q: Is there a Claude API call that just lists chats, or do I have to already know each chat's ID?**

You don't need the IDs up front. The List chats endpoint, one of the Claude API's compliance endpoints, lists them:

```http
GET /v1/compliance/apps/chats
```

It returns chat metadata, such as each chat's `id`, `name`, `created_at`, `updated_at`, `project_id` and `href` (a URL for viewing the chat in claude.ai). It is built for targeted compliance review, so you can narrow the list by user, organization, project, creation time or update time. Some filters depend on each other. For example, `project_ids[]` requires `user_ids[]`, and omitting `user_ids[]` makes the query org-wide.